**Q: To make someone admin of a single workspace, do I pass `role="workspace_admin"` to `users.update` in the Claude Admin API?**

No, that mixes two separate kinds of role. `client.organization.users.update` sets `role`, the organization-level role, such as `developer`. Access to a specific workspace is controlled by `workspace_role`, with values such as `workspace_developer` and `workspace_admin`, through the `client.organization.workspaces.members` calls. In the Python SDK:

```python
client = anthropic.Anthropic()

# Organization role
client.organization.users.update("user_01WxYzAbCdEfGhJkMnPqRsTu", role="developer")

# Workspace role
client.organization.workspaces.members.update(
    "user_01WxYzAbCdEfGhJkMnPqRsTu",
    workspace_id="wrkspc_01JwQvzr7rXLA5AGx3HKfFUJ",
    workspace_role="workspace_admin",
)
```

If the person isn't in the workspace yet, use `members.add`, which also takes `workspace_role`. For Claude Console organizations, run these changes with an access token in `ANTHROPIC_AUTH_TOKEN` and `ANTHROPIC_API_KEY` unset.